A retailer's inventory assistant reaches its stock database through an MCP tunnel in Claude Enterprise. The connect token expires next month, so an Owner tries to create its replacement in claude.ai and sees **Creating tunnel tokens is turned off for this organization**. The tunnel itself still carries requests normally.

The message comes from the organization's setting for allowing new API keys. Both kinds of tunnel token, connect tokens and setup tokens, follow that setting, so neither can be created while new API keys are disallowed. Tokens that already exist stay valid until they expire, which explains why the assistant still works.

The Owner should ask the Anthropic account team how to allow new API keys. The timing matters for this retailer: the question needs to go out before the current connect token expires.